On the latency dashboard of a true-crime trivia game, the second model has no row of its own, even though declined requests are being resent to it. The Python client registers its timing function first and the Anthropic SDK's refusal-fallback middleware second.

The refusal-fallback middleware is opt-in. It resends a `client.beta.messages` request that Claude declined (`stop_reason: "refusal"`) to a fallback model, and that second request travels only through middleware registered after it. Anything registered earlier does not see the resend as a request of its own.

Swapping the positions fixes the dashboard. Here `refusal_fallback` is a placeholder variable for the SDK's middleware, and `timing_middleware` is the game's own function:

```python
client = Anthropic(middleware=[refusal_fallback, timing_middleware])
```

The timer now runs on the resent request too. Loggers follow the same rule. On streaming requests, a refusal can return with no resend, leaving no second request to time.